An update to a Claude Tag Bundle's instructions takes effect for new sessions only. A Bundle is a named set of access, with optional instructions for Claude, attached to Slack channels or workspaces. After the text is replaced through the Claude Tag API (beta, for Claude Enterprise organizations), any session that starts later receives it. Sessions that were already running when the update happened don't get the new wording.